Marta is writing instructions for a logistics agent and wants to tell it which folder holds its saved notes. She labelled the container "Ops & Runbooks" in Terraform and can't tell what the folder will be called.

For a store managed by the `anthropic_beta_memory_store` resource in the Anthropic Terraform provider, the directory in a session sits under `/mnt/memory/` and is based on the store's `name`. The name is lowercased, and every run of characters other than ASCII letters and digits becomes one hyphen. Applied to "Ops & Runbooks", the space, ampersand and space form a single run, which gives `ops-runbooks`.

Marta doesn't need to rely on working it out by hand. The session's memory store resource gives the exact path in `mount_path`, and that is the value to read.